Seven principles summarize how Claude is told to approach a peer comparison of companies. Two concern the choice of metrics: less is more, and choose metrics for your question. The other five are that structure drives insight, statistics show patterns, transparency beats complexity, comparability is king, and the analyst should document their choices. The list is the Key Principles Summary of comps-analysis, the comparable company analysis skill in the market-researcher plugin of Anthropic's financial-services GitHub repository.